**Q: After a revision, does k12-lesson-plan-creation rebuild everything or patch what changed?**

It depends on the output path. Anthropic's skill has Claude edit `lesson.json`, the lesson's common baseline, first, and then carry the revision into the documents the way the path's file says. For Docs and canvas, only the parts and pages whose content changed are updated. For Word, the documents are re-rendered. The path's file is the one chosen when the documents were made: `rendering/claude-artifact.md` when Design is in the artifact tool's type list, and `rendering/docx.md` when Design isn't listed or there is no such tool.